**Where is the Claude Managed Agents sandbox chart hosted, and how do I check that the install worked?**

The `cma-sandboxes` chart for Managed Agents (beta) installs from an OCI address in Anthropic's public registry. With the cluster prerequisites in place and your settings saved in `cma-values.yaml`, run:

```bash
helm install cma \
  oci://us-docker.pkg.dev/anthropic-public-registry/sandboxes/charts/cma-sandboxes \
  --version 0.1.2 \
  --namespace cma \
  -f cma-values.yaml \
  --wait
```

Follow it with the preflight check from the install guide. That guide is `sandboxes/kubernetes/README.md` in the `anthropics/anthropic-cli` repository on GitHub, and it also explains the setup for each kind of cluster, upgrades, and key rotation.